**Q: Can I just put `target/release/weather` as the command in Claude for Desktop's config? I'm on Windows, if that matters.**

No. The `command` for a compiled Model Context Protocol (MCP) server in `claude_desktop_config.json` must be an absolute path. To find it, run `cd` in Windows Command Prompt from your project directory. On macOS or Linux, `pwd` does the same job.

Windows adds two requirements. The JSON path must use double backslashes (`\\`) or forward slashes (`/`), and it must include the `.exe` extension. For the Rust weather server, the entry looks like this:

```json
{
  "mcpServers": {
    "weather": {
      "command": "C:\\ABSOLUTE\\PATH\\TO\\PARENT\\FOLDER\\weather\\target\\release\\weather.exe"
    }
  }
}
```

Replace the uppercase placeholders with your own folders.